**Do spend limits hold if the gateway's Postgres goes down?**

*I've always assumed a Claude apps gateway blocks everything when its database is unreachable, since it can't check caps. True?*

The default is the opposite. The `enforcement` block of `gateway.yaml` governs spend-limit checks when the Postgres store is unavailable, and its field `fail_closed_on_error` defaults to `false`. Enforcement therefore fails open during an outage, and inference stays up.

To fail closed instead, set:

```yaml
enforcement:
  fail_closed_on_error: true
```

That choice has a cost. Developers over their cap are blocked, but so is everyone else whenever the store can't be reached. Setting `true` also requires an `admin:` block in the same file, which is the section that enables spend limits.